A small game studio opened its AWS account through **Sign up for AWS (new)** and has never written an organization policy. Its developer assumes that nothing could block Anthropic from reaching the studio's bucket.

That assumption is wrong for customer-owned storage in Enterprise Frontier Safeguards (EFS), a Claude Platform beta. Such an account belongs to an AWS organization whose policies AWS manages. They include a resource control policy (RCP), `ManagedAccountResourceControlPolicy`, whose statement `DenyAnyoneOutsideMyOrgAndAWS` blocks outside principals. The studio needs an exception for Anthropic's account, and should read AWS's "Managed policies for your organization" before trying to change the policy.

For any other account, ask the team that manages the organization's policies whether an RCP denies AWS STS actions to outsiders. Another team often makes the change, so request it early.